An extra $0.50 USD per attempt went with a score 2.3 points higher on Anthropic's internal agentic-coding benchmark. The lower pair of figures, $0.84 USD per attempt and 86.6%, belongs to Claude Opus 5.5 at its default `medium` effort. The higher pair, $1.34 USD and 88.9%, belongs to Claude Fable 5.2, also at `medium`, and its score rests on one run only.